An office IT contractor is writing a Zoom integration that shows what meetings are coming up, fetches a SIP dialing address with its passcode, and changes the state of a media-stream app for a participant. He asks which permission each job needs. The Zoom plugin, a partner-built Claude plugin in Anthropic's knowledge-work-plugins repository, answers this in its granular OAuth scopes reference. Listing upcoming meetings uses `meeting:read:list_upcoming_meetings`. Getting a meeting SIP URI with passcode uses `meeting:write:sip_dialing`, a `write` scope even though the endpoint name begins with "Get". Updating a participant's Real-Time Media Streams (RTMS) app status uses `meeting:update:participant_rtms_app_status`. Each of the three is listed unsuffixed and with an `:admin` variant, for example `meeting:write:sip_dialing:admin`, and none is listed with a `:master` variant.